**Pull request description: prepare the refactoring bot's request builder for Claude Opus 4.6**

*Why.* The bot works through long code-cleanup tasks. Claude Opus 4.6 launched on February 5, 2026 as Anthropic's most intelligent model for long-horizon work and complex agentic tasks, which matches that workload.

*Change 1: remove the prefill.* The builder ended each request with a partial assistant message so that the model would continue from it. Claude Opus 4.6 does not support prefilling assistant messages, so that step is deleted.

*Change 2: switch the thinking mode.* The old requests used manual thinking, `type: "enabled"` with `budget_tokens`. That mode was deprecated for Claude Opus 4.6 at launch, and adaptive thinking was recommended. The builder now sends:

```
thinking: {type: "adaptive"}
```

*Change 3: expose effort in the bot's settings.* With `budget_tokens` gone, thinking depth is controlled by the effort parameter, which replaced it on new models. Effort trades response thoroughness against efficiency and so controls token usage. It started in beta for Claude Opus 4.5 on November 24, 2025. On February 5, 2026 it added Claude Opus 4.6 and stopped requiring a beta header, so this change adds no header.

*Left out on purpose: fast mode.* A reviewer asked about the `speed` parameter. Fast mode launched on February 7, 2026 in research preview for Claude Opus 4.6, with output token generation up to 2.5x as fast. It came at premium pricing and launch access ran through a waitlist. The bot runs unattended, so the team chose to skip it.